# Decision guide: getting the right copy of a Claude Code plugin to run

When two Claude Code plugins share a manifest name (the `"name"` in the plugin's manifest), the remedy depends on where each copy came from.

**Both copies came from marketplaces, and managed settings turn on neither.** The copy that Claude Code loads first holds the name, meaning its hooks run and the other copy's are left out. If you want the other copy's hooks, disable or uninstall the holder and then run `/reload-plugins` in the session. That reload registers the hooks of the copy that remains and removes the related note from the `/plugin` **Errors** tab, a note that requires v2.1.296 or later.

**Both came from marketplaces, and your organization's managed settings turn one on.** The managed copy holds the name. Disabling it isn't possible for you, and the second copy's hooks stay off for as long as the two are installed together.

**One copy arrives through `--plugin-dir`.** This is a session-only plugin, and while enabled in a terminal session it replaces a same-named marketplace or skills-directory plugin. Give its id the value `false` under `enabledPlugins` in any settings file. The id is the manifest name plus `@inline`, so a plugin named `hello-plugin` needs this entry:

```json
"enabledPlugins": {"hello-plugin@inline": false}
```

The same entry switches the plugin off when a parent process supplies the flag on your behalf. With the session-only copy disabled there is no shadowing, and the marketplace or skills-directory copy loads.